**I assume the Slack GIF skill just uses PIL's own rotate method for spinning things. Is that right, and can it do a wobble too?**

That's right. For a spin or rotate animation, Anthropic's slack-gif-creator skill turns the object around its center using PIL directly, with bicubic resampling:

```python
image.rotate(angle, resample=Image.BICUBIC)
```

For a spin, `angle` changes linearly across the frames. A wobble uses the same call with one change: the angle is driven by a sine wave in place of the linear progression, so the object rocks back and forth. Since the skill supplies no pre-made animation functions, the loop that computes the angle for each frame is written for the GIF at hand.